At the end of each session, Amara's garden-planning agent runs a script she wrote that picks facts to keep, and the next session gets them pasted into its first prompt:

```python
preamble = "\n".join(f"- {k}: {store.load(k)}" for k in store.keys())
```

Here `store` is her simple key-value object. The pattern works, but Amara must decide what to save and when to load it, and her guesses keep missing details that turn out to matter.

The Claude API's `memory_20250818` tool moves those decisions into the tool-use loop. The model chooses what to save and when, and it is better positioned for that work because it knows mid-reasoning which facts matter and when it needs to recall them. She also gets full file operations and an auto-injected protocol prompt. What remains hers is the storage backend, because the tool is client-side.